A tech lead maintains the `.mcp.json` file for her team's project. One remote server, reached over HTTP, holds a handful of tools that Claude Code uses in every exchange, and she wants those ready immediately while the remaining servers keep loading only when needed.

Claude Code defers Model Context Protocol (MCP) tools by default through tool search, which discovers them on demand. The `alwaysLoad` field exempts a single server from that deferral:

```json
{
  "mcpServers": {
    "core-tools": {
      "type": "http",
      "url": "https://mcp.example.com/mcp",
      "alwaysLoad": true
    }
  }
}
```

The tools of `core-tools` now load into context regardless of the `ENABLE_TOOL_SEARCH` setting, and other servers stay deferred. She should reserve this for a few tools needed on every turn, since each upfront tool uses context that the conversation would otherwise have.